**Name and goal fields in the New project dialog**

In the **New project** dialog for Claude Code projects (public beta), **Name** sets how the project appears in the **Projects** list. **What do you want to work on?** is optional and takes one line that becomes the project's goal, such as "Hold p95 API latency under 200 ms". Claude in the project conversation works toward that goal. You can add a goal later in **Project settings > Memory**. Standing rules for how threads should work belong in project instructions, which you set after the project exists.